Anthropic's recovery run is a separate step from your repair of a customer-owned Amazon S3 bucket in Enterprise Frontier Safeguards (EFS, beta). Anthropic has to run it after you restore the bucket, and success isn't guaranteed, so Sealed Safety Data can still be lost. Restore the bucket as soon as you can. For a write failure that lasts more than about an hour, tell your Anthropic account team at once, then tell them again when the bucket works.